**An explicit `fallbacks` list on Claude Fable 5.2**

`fallbacks` re-runs a declined request on another model. If you set an explicit list for Claude Fable 5.2, name only that model's permitted fallback targets. You can also set `fallbacks: "default"` or build your own retry. The parameter is in beta on the Claude API and Claude Models on Google Cloud (Anthropic managed), and it needs the `server-side-fallback-2026-07-01` beta header. Code moving from Claude Opus 5 should also handle every `stop_details.category` value, since Claude Fable 5.2's safety classifiers cover more categories.